A developer at an airline is designing a database table for an internal catalog that mirrors the company's collections of Claude plugins. She needs to know which columns identify a collection and say where its content comes from.

The Claude Enterprise Plugins API represents each collection as a `plugin_marketplace` object. Its identifying fields, shown here as an excerpt, look like this:

```json
{
  "type": "plugin_marketplace",
  "id": "marketplace_01VbNcMxZaSdFgHjKlQwErTy",
  "name": "engineering-tools",
  "owner": { "type": "organization" },
  "source": "github"
}
```

The `id` carries the prefix `marketplace_`. The `name` is fixed for the marketplace's lifetime, so the catalog needs no rename handling. The `owner` has the same shape as the owner on a plugin, which lets one parser serve both. The `source` field is one of `manual`, `github`, `gitlab`, or `public_git`.